**Planning memo: model upgrades and cloud moves for services on the tool runner**

To: platform group. Subject: which of next quarter's changes keep the SDK tool runner available.

Our Go and Ruby services rely on the tool runner, the beta feature in Anthropic's SDKs that executes tools when Claude calls them and manages the conversation. Two new teams will write in Java and PHP. All four languages have the runner, as do Python, TypeScript and C#.

**Models in production now.** Among Claude 4-generation models, the supported IDs are claude-opus-4-8, claude-opus-4-7, claude-opus-4-6, claude-opus-4-5-20251101, claude-sonnet-4-6 and claude-haiku-4-5-20251001. Our services on claude-sonnet-4-6 and claude-opus-4-7 are covered.

**Upgrade targets.** The newer supported models, grouped by family:

- Opus: claude-opus-5, claude-opus-5-5, claude-opus-5-6
- Sonnet: claude-sonnet-5, claude-sonnet-5-5, claude-sonnet-5-6
- Haiku: claude-haiku-5-5
- Fable: claude-fable-5, claude-fable-5-1, claude-fable-5-2
- Mythos: claude-mythos-5, claude-mythos-5-1, claude-mythos-5-2, claude-mythos-preview

Moving the Go service from claude-sonnet-4-6 to claude-sonnet-5-6 therefore stays within the supported list.

**Hosting.** The runner has beta status on every platform that offers it. Those platforms are the Claude API, Amazon Bedrock, Amazon Bedrock (bedrock-runtime), Claude Platform on AWS, Microsoft Foundry, and Claude Models on Google Cloud. For Google Cloud, both the Anthropic managed and the Google managed forms are included. The proposed relocation of the Ruby service from the Claude API to Microsoft Foundry keeps the feature available, still as a beta.